New files keep appearing in the Amazon S3 bucket of a mining company's shift-handover assistant, yet the developer searching AWS CloudTrail **Event history** finds no entry for any of those writes.

Nothing is broken. With customer-owned storage in Enterprise Frontier Safeguards (in beta) on Claude Platform, **Event history** shows the calls in which Anthropic assumes one of the customer's roles. Reads, writes and deletes of objects are a separate category, Amazon S3 data events, and **Event history** leaves them out.

To have CloudTrail record them, she turns on data event logging for the bucket. AWS charges for that logging, so the team should weigh the cost before enabling it.